For a month's totals of Zoom meetings, minutes and participants, along with an array of dates, an app requests the daily usage report. The partner-built Zoom plugin's "Usage Reporting & Analytics" guide says the returned fields are `total_meetings`, `total_meeting_minutes`, `total_participants` and `dates[]`. The period is chosen with `year` and `month` query parameters, such as `?year=2024&month=1`, on a GET request to `https://api.zoom.us/v2/report/daily`. The guide wraps the call in `getDailyUsage`:

```javascript
async function getDailyUsage(year, month) {
  const response = await axios.get(
    `https://api.zoom.us/v2/report/daily`,
    {
      params: { year, month },
      headers: { 'Authorization': `Bearer ${accessToken}` }
    }
  );
  return response.data;
}
```